The skill named meta-ads-attribution-reconciliation is included in Meta Ads Skills - Automations.app, a plugin that Automations.app made for the Claude marketplace. Its job is to reconcile Meta-attributed conversions with analytics and CRM (customer relationship management) data. It does this using explicit windows, conversion definitions, and time zones.